**Incident review: a worker restart left a conversation unrecoverable**

*What happened.* A tutoring service used message threads, the beta Claude Messages API feature in which the server briefly keeps a conversation and later turns send only new messages. It ran on the SDK thread helper and saved just the latest response `id` to its database. A deploy restarted the worker mid-lesson. When the student returned, the new worker sent a continue request with the saved `id` and received a 404 error with the code `thread_not_found`. It had no messages to resend.

*Cause.* The helper creates the thread, continues it, adds the `message-threads-2026-08-12` header and replays when a thread can't be continued. It replays from a copy of the conversation that lives in memory for as long as the helper object does and is saved nowhere else. The restart destroyed that copy. The team had treated the server as the record, although the application is the source of truth.

*Why no earlier signal appeared.* Responses to create and continue requests never say whether the turn was stored. The next continue request is the only test.

*Fixes adopted.*
- Every message is now written to the service's own store.
- On `thread_not_found`, the worker replays. It sends the full conversation, including the student's new message, with `system` and `tools` in a new request carrying `"thread": {"type": "create"}`, then continues from the new response `id`.

*Proposal declined.* One engineer suggested tracking each thread's age with a timer. No timer is needed: the worker sends the continue request and replays if the 404 comes back.